**Decision guide: which request archives a vault on your platform?**

A vault (the `BetaManagedAgentsVault` object) keeps credentials that agents draw on during sessions. The beta Archive a Vault call ends in `/v1/vaults/$VAULT_ID/archive` everywhere, but the start of the URL and the authentication depend on where you reach Claude.

**Calling the Claude API directly.** Use `api.anthropic.com`, send an empty-body POST and supply the API key as a bearer token.

```bash
curl https://api.anthropic.com/v1/vaults/$VAULT_ID/archive \
    -X POST \
    -H 'Content-Length: 0' \
    -H 'anthropic-version: 2026-10-21' \
    -H 'anthropic-beta: managed-agents-2026-04-01' \
    -H "Authorization: Bearer $ANTHROPIC_API_KEY"
```

**Using Claude Platform on AWS.** The URL is `https://aws-external-anthropic.$AWS_REGION.api.aws/v1/vaults/$VAULT_ID/archive`. Sign the POST with curl's `--aws-sigv4 "aws:amz:$AWS_REGION:aws-external-anthropic"` and `--user "$AWS_ACCESS_KEY_ID:$AWS_SECRET_ACCESS_KEY"`. Anthropic's example adds the headers `x-amz-security-token: $AWS_SESSION_TOKEN` and `anthropic-workspace-id: $ANTHROPIC_AWS_WORKSPACE_ID`.

**Using Google Cloud (Anthropic managed).** Send the POST to `https://claude.googleapis.com/v1/projects/$ANTHROPIC_GOOGLE_CLOUD_PROJECT/locations/global/workspaces/$ANTHROPIC_GOOGLE_CLOUD_WORKSPACE_ID/invoke/v1/vaults/$VAULT_ID/archive`. Authenticate with `Authorization: Bearer $(gcloud auth application-default print-access-token)`. The example request sets `Content-Length: 0`.

Several differences help when adapting a script from one platform to another. The AWS example names the workspace in a header, whereas the Google Cloud example places the workspace ID and the project in the URL path. A region appears in the AWS host name, and the Google Cloud path uses the location `global`. `Content-Length: 0` is present in the direct and Google Cloud examples and absent from the AWS one. All three examples send `anthropic-version: 2026-10-21` and `anthropic-beta: managed-agents-2026-04-01`.